**Local or remote browsers for automation in Claude Code**

Browser automation needs a browser to run in, and that browser can be local or remote. Claude Code users can have both options from a single plugin in the Claude marketplace: it works with local Chrome and also with remote sessions. Browserbase powers that plugin, which is called Stagehand and takes its instructions in natural language from the conversation with Claude.